Two kinds of residue can outlast the removal of a Claude Enterprise MCP tunnel from Kubernetes. Pods or a Job from a failed setup are cleared by deleting the Job and its objects:

```bash
kubectl delete job,sa,role,rolebinding,netpol -n mcp-tunnel \
  --field-selector metadata.name=mcp-tunnel-setup
```

The other kind applies to Argo CD, where an object may stay in place. Open it with a tool such as `kubectl edit` and take out the finalizer named `argocd.argoproj.io/hook-finalizer`.